Halfway through handing off a long lookup job, a recruiter gets an urgent message from a hiring manager. He hesitates to leave the page, worried that the job will stall the moment he looks elsewhere, and he has been sitting idle to watch it finish.

He does not need to watch. Claude in Chrome, the extension that lets Claude act in the browser for paid plan users on Chrome, continues working when the user switches tabs. He can start the research task, jump to email and deal with the urgent message while Claude keeps gathering information. The requirement is that Chrome stays open.

To avoid checking back repeatedly, he turns on notifications. Claude then pings him in two cases: when it needs his permission and when the task is complete.